**A matching job ID is not grounds for trust**

Output that arrives minutes after a tool call and quotes the right job ID still comes from a tool, so an application on the Claude API gives it the same suspicion as other tool output. The `user` message that carries it isn't consent either: if Claude next calls a deploy or payment tool, that message doesn't stand in for the user's approval. Both cautions concern late results, the delayed `tool_result` blocks of async tool calls.